A ticket in a meal-kit company's backlog reads "edit the existing credential so it can also list our groups, five minutes." The engineer who picks it up finds no way to change what the key is allowed to do.

The credential is a Compliance Access Key (`sk-ant-api01-...`) for the Compliance API, and its scopes, the permissions selected for it, can't change after it is created. Adding a scope means creating a new key that carries it and switching the integration to that key.

The 403 `permission_error` message shows what to select. `Got:` lists the current key's scopes, and `Needed one of:` lists what the read endpoint accepts. For a groups endpoint, the new key needs `read:compliance_org_data` selected. It should also include any scopes that the integration's other calls depend on. Retrying with the old key keeps returning the 403.